Up to 4 processor cores and 4 GB of memory are what Claude Science code gets by default on a Mac or Windows PC. The memory ceiling rises to 8 GB on a computer with more than 16 GB, except on Intel Macs and Windows on Arm PCs, whose default stays at 4 GB in every case. These limits, which you can raise, belong to the virtual machine that Claude Science uses by default to keep code apart from other software and from files that haven't been added.